**`limit` and `page`**

`limit` and `page` are the query parameters of the polling endpoint for Claude Managed Agents session events:

```
GET /v1/sessions/{id}/events
```

When `limit` is left out, it takes the default value 1000. The `page` parameter is used for paging through the list. The endpoint is a plain paginated GET that responds immediately, so it does not wait for new events to arrive the way a long-poll would.